A tool call frame is the request, marked `type: "tool_call"`, that Inference hooks send when Claude produces tool calls. Inference hooks are available only to Claude Enterprise organizations, and the frame goes to the organization's AI security server, the HTTPS service that returns allow or deny verdicts. Anthropic sends one frame that lists the calls. The server's single verdict applies to everything in that frame, so it cannot approve one listed call and block another.